`APIConnectionTimeoutError` in the Claude TypeScript SDK catches a client timeout, which means that the SDK stopped waiting. `APIConnectionError` is wider, covering each connection failure before a response arrives, with client timeouts among them. Wider still is `APIError`, which adds error responses and error events in a stream but misses a dropped stream. The classes are properties of `Anthropic`. A status without its own class, like 402, is found through `status` on the caught error `err`:

```typescript
if (err instanceof Anthropic.APIError && err.status === 402) {
  // handle the 402
}
```